**Claude 3.5 Sonnet and Claude 3 Haiku in the recorded Promptfoo run**

Claude 3.5 Sonnet, labeled "3.5 Sonnet: T-0.0", was the best performing provider in the recorded end-to-end Promptfoo run of the July 2024 Claude Cookbook guide on Retrieval Augmented Generation (RAG). Its average score was 85.00%. Claude 3 Haiku, labeled "Haiku: T-0.0", was the worst performing provider at 78.00%. Promptfoo is an open source LLM evaluation toolkit, and re-running its eval overwrites the recorded results with those of the models in `promptfooconfig_end_to_end.yaml`.